**The one-time Vertex project approval prompt in Claude Desktop**

Some Vertex users on third-party (3P) deployments were asked once, after updating to Claude Desktop v1.40609.0 (2026-08-27), to approve a project value, and the app quit if they declined. The prompt affected installs whose bootstrap URL the user had set up personally, through Settings or a local configuration file. Device-management delivery never triggered it, nor did a bootstrap URL set by device management or covered by `trustBootstrapDelivery: true`. The two keys involved, which from then on also had to follow the Google Cloud project format, were `inferenceVertexProjectId` and `inferenceVertexWorkforceUserProject`.